Each command that lists, revokes, or mints worker keys after a self-hosted Claude Managed Agents restore needs three things: your API key, the server's address, and the environment to act on. The API key arrives through a pipe from `echo "$ANTHROPIC_API_KEY"`, matched by `-key-file -`. The address `http://127.0.0.1:8400` goes in `-base-url`. The environment's `env_...` ID goes in `-env`. All of these are flags of `./cma-server-admin`, which you launch from the top directory of the archive for the release that the backup came from.

```bash
echo "$ANTHROPIC_API_KEY" | ./cma-server-admin mint-key \
  -base-url http://127.0.0.1:8400 -env env_01595EKxaaTTGwwY3kyXdtbs -key-file -
```